The Zoom plugin's SDK Upgrade Workflow names https://developers.zoom.us/changelog/ as its canonical source. The changelog is filtered by product and platform, a combination the workflow calls a lane, and the RSS link for that filtered lane is located. Only that feed is used to collect releases. If feed discovery is unclear, the workflow says to open the filtered changelog page, locate the RSS icon or link, and confirm that the feed's entries match the same product/platform lane.